Per-message effort and preserved thinking both concern multi-turn work with Claude Fable 5.1, but they address different things. Per-message effort allows the effort level, which steers how much the model thinks, to change partway through a conversation without invalidating the prompt cache. Preserved thinking covers the model's thinking blocks: it determines when the blocks that Claude Fable 5.1 produced stay usable, both across model switches and across changes to the conversation.